Python and Rust developers install no separately named Anthropic package to reach Claude Platform on AWS. A Rust project runs `cargo add anthropic --features aws` and then calls `anthropic::platforms::aws::Client::from_env()?`. A Python project runs `pip install -U "anthropic[aws]"` and then writes `from anthropic import AnthropicAWS`. In both languages the support arrives through the regular `anthropic` package with its `aws` option switched on.